**A weekly review for outdated channel notes**

Repositories, owners and conventions change, while the notes Claude saved about them weeks earlier can still describe the old state. A request in the Slack channel to go through its memory and remove whatever has stopped applying cleans this up once. Repeating the cleanup needn't be manual: a routine can rerun the same review on a schedule, and once a week is a good interval. Pruning of this kind keeps Claude Tag memory useful over time.